The OneSignal MCP server connects AI agents to OneSignal's customer engagement platform through the Model Context Protocol (MCP). According to its Claude marketplace listing, agents using the server can help create personalized omnichannel messaging, meaning messaging that spans multiple channels. The listing names six of them: push, email, SMS, RCS, in-app messaging and Live Activities.